When the code to be scanned lives on GitHub.com or on GitHub Enterprise Server, Claude Security (beta, Enterprise plans) needs permission to reach it. Giving that permission is a job for an owner and has two parts: installing an app, and granting that app access to the repositories the team wants checked for vulnerabilities. The app is the Claude GitHub App, at github.com/apps/claude.